**Evidence and logging in the feedback-loop play**

In the feedback-loop play of Anthropic's AI-native SDLC playbook, where Claude checks its own work before a person reviews it, the evidence is what Claude ran and pasted: the literal output of `make test`, the build log or the screenshot diff. That evidence therefore comes from the toolchain. It is recorded in two places, the session transcript, which the OpenTelemetry export forwards to the organization's observability stack, and the pull request's check run. The code owner reviewing the pull request gives the approval and can concentrate on intent and risk.